A freelance consultant wants clients to keep adding his plugin catalog through one simple web link, because the link is already in his onboarding emails. Installs through that link keep failing, though, and he has been emailing zip files as a stopgap.

He can keep the link. In Claude Code, a marketplace added as a URL like `https://example.com/marketplace.json` brings down only that one file, so entries with relative paths can't be installed. The remedy is to give every entry a source that Claude Code is able to fetch by itself. A GitHub repository works:

```json
{ "name": "my-plugin", "source": { "source": "github", "repo": "owner/repo" } }
```

Here `source` is an object naming the source type and the repository instead of a path string. Each entry in the marketplace file needs such a source, not just the first one that failed.